**Q: QuickBooks connected. Where does business-pulse get cash, revenue and receivables?**

With QuickBooks as the ledger, the business-pulse skill in Anthropic's Small Business plugin draws on two tools and the invoice list. The cash or bank balance comes from `cash_flow_quickbooks_account`, shown with a delta against the prior week if one is available. Month-to-date revenue, comparing the current month with the prior month, comes from `profit_loss_quickbooks_account`.

The QuickBooks invoice list supplies the rest. Outstanding receivables are the open or unpaid invoices. Accounts receivable (AR) aging groups them by days since due: 0–30, 31–60 and 61+. Overdue invoices are those more than 30 days past their due date, each named with customer, amount and days overdue.